Siobhan added `--log-file` to her start script, hoping it would end the `Resource temporarily unavailable` write errors that kept killing the script. The errors continued.

For a runner or orchestrator in a Claude Code self-hosted environment (public beta on Team and Enterprise plans), `--log-file` only mirrors the log to a file while the process keeps writing to stdout and stderr. The fix is a shell redirect to a file that the script's user can create, placed ahead of any `&` that backgrounds the command:

```bash
claude self-hosted-runner --environment-secret-file /etc/claude/environment-secret --base-dir '<writable-dir>' >> "$HOME/claude-runner.log" 2>&1
```

She replaces `<writable-dir>` with a writable path. Her script's own output goes where it did before, while the runner's stdout and stderr, startup errors included, land in that file. Siobhan keeps `--log-file` as well, because the redirect doesn't change what it receives.